**Q: `misconception-miner` in the Oak National Academy plugin for Claude: where does it get its material, and what comes back?**

It draws on Oak's misconception graph. For a given topic, `misconception-miner` surfaces the known pupil misconceptions held in that graph, according to the plugin's Claude marketplace listing. Every misconception is paired with two things: how the error shows up, and a concrete teacher response. The same plugin also includes `find-misconceptions`, which pairs each documented misconception with a teacher response too, but alongside where it surfaces in the teaching sequence. Both are meant for questions about what pupils get wrong.